Priyanka leads a small backend team and has been running three terminal windows of Claude Code side by side, copying notes between them so that one works on the database layer while another handles the API. She wants the agents to collaborate without her acting as messenger.

Agent teams address this. Claude Code 2.1.32, released February 5, 2026, added them as a research preview feature for multi-agent collaboration. The feature was not on by default: it required setting an environment variable.

```bash
export CLAUDE_CODE_EXPERIMENTAL_AGENT_TEAMS=1
claude
```

The release carried a warning Priyanka should weigh before trying it on a large job: agent teams are token-intensive. She can confirm that her installation is 2.1.32 or later by running `claude --version`.